Subscription support is the help Anthropic's team gives to paid Claude subscribers who are having trouble accessing their account. The team can help locate login information, process subscription cancellations and check refund eligibility. Before assisting with any of these tasks, it needs to validate details about the account and the payment method that was used.